**Q: Without threads, when I leave out one of Claude's responses in an async tools conversation, I just modify my last `user` message and resend. What's the equivalent on a message thread?**

The async tools procedure for a left-out response does call for changing the `user` message you sent last, but a continue request can't do that. Message threads (Messages API, beta header `message-threads-2026-08-12`) are append-only, and no later request can alter a message that came earlier.

Make the change on your side instead. Edit the message in your own copy of the conversation, then replay the edited copy in a new thread: full `messages`, `system` and `tools`, plus `"thread": {"type": "create"}`. From there, continue from the `id` of the new response rather than from the old thread.